**`CanUseTool` (TypeScript Agent SDK)**

`CanUseTool` is the type of a custom permission function in the TypeScript Agent SDK. A function of this type replaces the interactive permission prompt. The SDK calls `canUseTool` when the permission evaluation flow, the process that decides how a tool call is handled, resolves to a prompt. This example denies every request that reaches it:

```typescript
const canUseTool: CanUseTool = async (toolName) => ({
  behavior: "deny",
  message: `${toolName} was not approved`
});
```